Marcus, a bootcamp student, is reading a notebook on letting Claude look up its own tools. He scans the sample output for the lookup step, cannot find it, and assumes he missed something.

He did not. In the Claude Cookbook recipe "Tool search with embeddings" (November 24, 2025), which uses the Anthropic Python SDK, sets `MODEL = "claude-sonnet-5-5"` and sends the beta header `advanced-tool-use-2025-11-20`, neither recorded run shows a call to `tool_search`, the tool for finding other tools. For "What's the weather like in Tokyo?", Claude called `get_weather` in turn 1. For $10,000 at 5% over 10 years with monthly compounding, it called `calculate_compound_interest` in turn 1. Both final answers came in turn 2 and rested on mock tool results, such as 75°F and partly cloudy, or $16,470.09.

The request in that loop passes this tool list:

```python
tools=TOOL_LIBRARY + [TOOL_SEARCH_DEFINITION],
```